# Code review: script comments about the self-hosted Agent Proxy

This shell script runs in a Claude Code session behind a self-hosted Agent Proxy with default settings. Its comments describe the checks, the request descriptions that the proxy sends Anthropic before forwarding.

```bash
# 1: the check only contains the host
curl "https://builds.example.com:8443/jobs?token=$JOB_TOKEN"

# 2: header values are never in the check
curl -H "X-Build-Key: $BUILD_KEY" https://builds.example.com/status

# 3: the check includes this token
curl -H "Authorization: Bearer $TOKEN" https://builds.example.com/status
```

**Comment 1 is wrong.** The check carries the method, scheme, host, port, path, and content length, among other details, plus a random request ID and the features the proxy supports. By default it also carries the entire query string, so the value of `token` reaches Anthropic.

**Comment 2 is wrong.** By default, every header the proxy doesn't remove is sent with its value, including cookies and API keys in headers other than `Authorization`. The value of `X-Build-Key` is in the check. If the header were stripped, Anthropic would get only its name.

**Comment 3 is wrong.** For the session's `Authorization` header, Anthropic receives the name alone.

**Missing from the comments.** Every check does carry one credential. The session sends the proxy its Anthropic-issued credential as `Proxy-Authorization`, and the proxy removes that header and moves the credential into a separate field. For a credential that works only through the proxy, that field carries the Anthropic token the proxy keeps for it.

**If the script later calls GitHub.** In a session with Anthropic-managed git, the proxy relays GitHub requests to Anthropic with their cookies, query-string tokens, and bodies, and Anthropic also receives the response. `Authorization`, `Proxy-Authorization`, and stripped headers are removed first.